On the build server of a board-game publisher, `ANTHROPIC_API_KEY` is set for every job. A C# tool that proofreads rulebooks with Claude is meant to use saved credentials named "editorial", so its author has been clearing that variable before each run.

The C# SDK v13 (API version `2026-10-21`) makes that step unnecessary. When code passes one credential (`ApiKey`, `AuthToken` or `ClientOptions.Credentials`), the client uses it and ignores the environment: it reads no credential environment variable and no profile on disk.

Looking up a named profile, a set of credentials stored on disk, follows the same logic:

```csharp
AnthropicCredentials.Resolve(profile: "editorial")
```

In v13 this call returns the credentials of that profile even when `ANTHROPIC_API_KEY` or `ANTHROPIC_AUTH_TOKEN` is set. The tool must still pass only one credential, because a second one throws an `ArgumentException`.